**Example 2 of tres-data-collection-commit: a two-wallet balance refresh**

The second illustrative example in the TRES Finance plugin's tres-data-collection-commit skill is a quick balance refresh for two named wallets. The user picks "Treasury Hot and Treasury Cold." Claude queries `internalAccount` to resolve those names to wallets, then lists each with its address and chain in the confirmation summary:

```
- Treasury Hot (0x1887...3Cdd, ETHEREUM)
- Treasury Cold (0x89Ba...92a8, ETHEREUM)
```

When the user answers "Go," Claude starts the Commit, the TRES data-collection job, limited to balances and to those wallets:

```
triggerCommit(balancesOnly: true, internalAccountIds: [...])
```